`telemetry-destinations-2026-08-11` is the value that beta-era clients send in the `anthropic-beta` header when they call the Claude API's telemetry destinations API. That API manages destinations, the OTLP endpoints that receive OpenTelemetry spans. Requests carrying the header continue to succeed, and the SDK and CLI versions released during the beta are among the clients that still work. The header also fixes the response format, which stays on the beta's field names.

```http
anthropic-beta: telemetry-destinations-2026-08-11
```

Migration has two steps: stop sending this header, and read the new field names.